The Faraday connector authenticates with OAuth 2.0. On first use, Claude opens a browser in which the user signs in to Faraday and authorizes access. According to the connector's listing in the Claude marketplace, no API keys are stored in Claude. The connector lets Claude configure and operate an account on Faraday, a customer context platform, in natural language.